**I've been pasting my 20 trigger test queries for an Agent Skill in by hand. Is there a less painful way?**

Script it, because 20 queries at 3 runs each is 60 invocations. Loop over the queries file, run each query `RUNS` times, count how often the skill was invoked, and emit one record per query. In bash with `jq`, the output step looks like this:

```bash
jq -n \
  --arg query "$query" \
  --argjson should_trigger "$should_trigger" \
  --argjson triggers "$triggers" \
  --argjson runs "$RUNS" \
  '{query: $query, should_trigger: $should_trigger, triggers: $triggers, runs: $runs, trigger_rate: ($triggers / $runs)}'
```

Here `trigger_rate` is triggers divided by runs. If your agent client supports it, end a run early once the agent has either consulted the skill or begun working without it. That can significantly cut the time and cost of the full eval set.